Routing forms are covered in Claude by a pair of tools, one named for listing and one named for getting. Listing corresponds to `routing_forms-list_routing_forms`, and fetching one form corresponds to `routing_forms-get_routing_form`. The pair belongs to Calendly, the Claude marketplace plugin whose short description is "Manage scheduling and access meeting recaps," and both names are shown under its Tools heading.